# Decision Guide: A Meeting Cannot Be Found or Opened on the Zoom MCP Server

The troubleshooting guide in the partner-built Zoom plugin for Claude separates meeting lookup problems by symptom. Match the symptom first, then apply the fix.

**If a tool fails on scope**, the access token lacks a named permission that the server requires. `search_meetings` needs `meeting:read:search`, while `get_meeting_assets` needs `meeting:read:assets`.

**If semantic search returns nothing useful**, consider four common causes:
- AI Companion features were not enabled for those meetings.
- The query is too narrow.
- The date window is too narrow.
- The meeting is easier to locate through the `recordings_list` tool.

The fixes are to enable Smart Recording and Meeting Summary, try shorter search terms, widen `from` and `to`, or fall back to `recordings_list`.

**If meeting assets cannot be retrieved although the token is valid**, the cause is most often one of three things. The token may be missing `meeting:read:assets`. The `meetingId` may have been guessed, when the right UUID or numeric ID was needed. The user may lack access to the assets of that meeting.

**If `get_recording_resource` cannot find its target**, call `recordings_list` first and use the identifier that this live listing returns. The number of a scheduled meeting should not be assumed to match the identifier used by the recording flow.

Identifiers account for failures in the last two branches, and `recordings_list` appears twice: as the fallback for a poor semantic search and as the first call in recording retrieval.